A reliability engineer suspects that her plant keeps fixing the same underlying faults, but she cannot find a report that shows it. She wonders which record would tell her the truth.

The breakdown-diagnosis skill in Claude for Manufacturing points to free-text close-out notes, the prose a technician writes when closing a maintenance work order. The skill's reference calls them the highest-value input in the plugin and gives this example:

> "Bearing was hot, replaced, coupling was misaligned again."

That one sentence holds a diagnosis, a repair and a recurring root cause that nobody has acted on. The reference argues that such notes come from the person with hands on the machine and are the most honest record in the plant, yet nobody has ever aggregated them. Each sits in a text field on a work order and is read once, by its author, and never again.